To show two espresso machines side by side, a kitchenware shop's developer wrote a parser that scrapes product names out of chat replies and guesses which pictures to attach. It breaks whenever the wording shifts.

The shopping agent in Claude for commerce takes another route. Claude for commerce is an open-source blueprint for commerce agents on Claude, and its shopping agent presents five kinds of content as UI components rendered in the conversation: products, comparisons, plans, order status, and the cart. The espresso shopper would get the comparison as a component in the chat.

The developer can see this in the retail example, whose storefront runs search, comparison, plans, cart, checkout, and memory over the built-in components. The code is at github.com/anthropics/commerce-agents, offered as a reference implementation to fork and adapt rather than as a supported product.